How your organization pays for the Claude API decides whether its Linked billing app (Claude Platform OAuth, beta) goes through review. If Anthropic sends your organization invoices for API usage, publishing the app involves no review by Anthropic. Later edits don't trigger one either, including a new name, logo, homepage, or redirect URI on the live app, which would start a review for other organizations. This payment arrangement is called invoiced billing.